A vendor sends back a revised data agreement, and the attorney handling it worries that a second review will object to a clause her team already accepted in the first round. The dpa-review skill in Anthropic's privacy-legal plugin (anthropics/claude-for-legal) addresses this by telling Claude to look in the outputs folder for prior `dpa-review` outputs on the same counterparty before it starts. The skill explains why: earlier reviews of a Data Processing Agreement set expectations about what was acceptable, what was flagged and what was settled. In its words, "A fresh review that silently contradicts the earlier one erodes trust in the work product." The folder's path comes from the `## Outputs` section of `~/.claude/plugins/config/claude-for-legal/privacy-legal/CLAUDE.md`.